# Roles in Linked billing: who approves, who sees what

Linked billing is part of Claude Platform OAuth, a beta service on the Claude API whose behavior can change during the beta. It lets an operator (the company that builds the app) bill Claude API requests to a customer's Claude organization. Roles in both organizations decide who can complete each step.

**In the customer's organization**, approving the link takes the Admin or Billing role. A person who holds neither role can't approve, so the operator's product should state the requirement before real customers try to link. The same two roles open the customer's Linked platforms page at https://platform.claude.com/keys/linked-platforms. That page shows the app's spend for the month against the cap within about a minute. Its cost and usage figures for the month refresh only every few hours.

**In the operator's organization**, the **Linked** status on the User profiles page of the Claude Console is visible to members with the Admin role only. A teammate without that role won't see it even when the connection exists. The app's **Overview** tab gives a second view: its **Linked customers** list pairs each customer with a connection ID, which should equal the ID stored from the code exchange.

These rules determine who takes part in a test. The operator tries the flow on a test customer, a second organization of its own, and checks two things in order. The link comes first, and confirming the **Linked** status needs an operator Admin. The bill comes second, and reading Linked platforms needs an Admin or Billing member of the test customer. The bill has to be read in the Console because a billed request that succeeds returns an ordinary response with no indication of the payer. After both checks pass, the operator publishes the app so that customers can link it.